Before shipping a subtitle-timing utility, its developer writes a startup check that rejects any configured model unable to run scripts in Claude's sandbox. She needs the allowed model IDs.

The relevant feature is the code execution tool on Claude Platform, which gives Claude Bash and file operations in a sandboxed container. These models support it:

- Fable: `claude-fable-5-2`, `claude-fable-5-1`, `claude-fable-5`
- Mythos: `claude-mythos-5-2`, `claude-mythos-5-1`, `claude-mythos-5`, `claude-mythos-preview`
- Opus: `claude-opus-5-6`, `claude-opus-5-5`, `claude-opus-5`, `claude-opus-4-8`, `claude-opus-4-7`, `claude-opus-4-6`, `claude-opus-4-5-20251101`
- Sonnet: `claude-sonnet-5-6`, `claude-sonnet-5-5`, `claude-sonnet-5`, `claude-sonnet-4-6`
- Haiku: `claude-haiku-5-5`, `claude-haiku-4-5-20251001`

Two entries carry conditions. Claude Haiku 4.5 lacks programmatic tool calling (sandboxed code calling the request's other tools) and REPL state persistence. For Claude Mythos Preview, code execution is supported on the Claude API and Microsoft Foundry.